`max_tokens` recommendations for Claude Opus 5.6 depend on the workload. For agentic coding, set this output limit to 128,000 tokens, which is the model's maximum. For other work at `xhigh` or `max` effort, the two highest levels of the token-spending parameter, start at 64,000. Limits of this size call for streaming the response.